**Worked example: budgeting a port with the Claude Code Migration Kit**

Large language ports with Claude Code are token-heavy. The README of the Claude Code Migration Kit (anthropics/code-migration-kit-with-claude-code) states that a production-scale port can consume billions of input tokens inside two weeks, and it prescribes how to estimate: "Budget with a visible multiplication: units of work × per-unit estimate, never a vibes number."

**The multiplication.** The figures below are invented for arithmetic only. Suppose a team is running a structure-preserving migration, one that keeps the same architecture and data structures, and counts files as its units. With 2,000 files and the team's own estimate of 500,000 input tokens per file, the budget line reads 2,000 × 500,000 = 1,000,000,000 input tokens. Anyone reading it can challenge either factor. In a redesign, the unit of work would be a module or subsystem instead of a file.

**The calendar.** The process works at any rate limit, but the schedule changes. At standard API limits, the team performs the same steps over a longer wall-clock period.

**The value.** The README then asks teams to weigh the figure against what the spend buys. It attributes most of the cost multiplier to the review topology, meaning the arrangement of review around the work, and reports that in the kit's testing this is where the catches came from.

**The evidence.** That claim points to `RUN-NOTES.md`, which records receipts from the kit's own test runs. To see what a finished run produces, the team can read `examples/`, a complete example run with a filled-in rulebook, inventory, diff report and parity scripts.